**How do we buy a second Claude Enterprise plan?**

*Our company already has Claude Enterprise, and a subsidiary wants its own plan. I've set up extra Team plans before through the team creation page, so I figured I'd do the same thing here. Is that right?*

For Enterprise, the path is different. Customers interested in purchasing multiple Claude Enterprise plans reach out to Anthropic's Sales team.

The team creation page you remember is the way to start a new Claude Team plan: you name the team there, and you can have several teams by purchasing several Team plans. For an additional Enterprise plan, start with a conversation with Sales.